**`files[]` as the part name in Create Plugin**

`files[]`, brackets included, is the name that every file part must have in a `multipart/form-data` request to Create Plugin (`POST /v1/organizations/plugins`) in the Claude Plugins API for Claude Enterprise organizations. A part named plain `files` is not read. In cURL, the following option sends the local file `SKILL.md` and sets its path within the Plugin to `skills/review-pr/SKILL.md`:

```bash
-F 'files[]=@SKILL.md;filename=skills/review-pr/SKILL.md'
```